**Q: My plan is to install Claude Desktop everywhere this week and send the third-party config next week. Any problem with that order?**

Reverse it. Claude Desktop on third-party (3P) is the standard app plus a managed configuration, and that configuration is what activates third-party inference mode. On the MDM profile path and the bootstrap server path (a minimal profile pointing at an HTTPS endpoint you operate), deploy the configuration before the app. Users then land directly in the third-party deployment the first time they open Claude. If you use the Anthropic-hosted Enterprise Admin Console, you deploy only the app, but the configuration still comes first. Save a configuration in the console, and then have users install the app and sign in.